**ai-crm-overview**

`ai-crm-overview` is one of the components included in the AI CRM by MakeBox plugin on the Claude marketplace. It is for working with the authorized AI CRM by MakeBox location. The listing names three tasks for it: identifying the current account, finding CRM (customer relationship management) tools, and following the user's permissions. The plugin it belongs to works through MakeBox MCP.